Having subscribed on a phone doesn't disqualify anyone from the monthly Claude API credits that come with Claude Max, Ultra, and Team plans. The subscriber opens a web browser and goes to claude.ai to claim them, whether the eligible plan was purchased through Claude for Android or through Claude for iOS.